**`input_transformations`, the mismatch header and hashes as log fields**

`input_transformations` entries, which report affected thinking blocks in a Claude API response, belong in the per-request log in full when diagnosing preserved thinking (the check that replayed thinking blocks match their conversation, on models such as Claude Sonnet 5.5). Next to them goes the `anthropic-thinking-prefix-mismatch` response header whenever it appears; it is unpublished and may change or stop. The third item is computed by the client: hashes of the canonical `system`, the name-keyed `tools`, and the `messages` up to each replayed thinking block. A changed hash exposes the offending request even without the header.